While a bike-share operator migrates its repair database, the workshop plugin should be off for a week. The developer switched it off company-wide, yet the mechanics still have it.

A group's setting overrides the organization-wide value for that group's members, and the mechanics have one. The Plugins API (Claude Enterprise only) withholds an organization-owned plugin reversibly in two steps, with no permanent delete:

1. Set the organization-wide installation setting to `not_available` with `POST /v1/organizations/plugins/{plugin_id}/installation_settings/{target}`.
2. Call `GET /v1/organizations/plugins/{plugin_id}/installation_settings`. Remove each group setting that it lists, or set it to `not_available`.

The writes accept the `write:plugins` scope, and they must go out one after another, never in parallel. One gap remains: a plugin that is already in a Claude Tag Bundle is not stopped from loading there by these steps.